**We retry coding tasks until the tests go green. Which Claude Opus 5.5 setup buys one passing result for the least money?**

On Anthropic's internal benchmark of 134 repository coding tasks, run on Claude Managed Agents in October 2026, Claude Opus 5.5 alone at `low` effort was cheapest, at $2.92 USD per passed attempt. Next came Claude Opus 5.5 at `medium` delegating to Claude Haiku 5.5 subagents: $4.81 USD with a delegation prompt and $4.86 USD without one. Claude Opus 5.5 alone at `medium` cost the most, $6.63 USD. The cheapest option also failed most often. At `low`, 63.0% of attempts passed, against 72.1% at `medium`. These are token costs at list prices and exclude session runtime.